Once an agent and an environment exist in Claude Managed Agents (beta), Java code can start a session and read back its ID. The request names the agent, gives the environment's ID, enables async tools and sets a title such as "Quickstart session". These values are assembled with `SessionCreateParams`, imported from `com.anthropic.models.beta.sessions`, and the ID of the returned object comes from `session.id()`.

```java
import com.anthropic.models.beta.sessions.SessionCreateParams;

var params = SessionCreateParams.builder()
    .agent(agent.id())
    .environmentId(environment.id())
    .asyncTools(BetaManagedAgentsSessionAsyncToolsEnabledParams.builder().build())
    .title("Quickstart session")
    .build();
var session = client.beta().sessions().create(params);
System.out.println(session.id());
```